Gabriel leads a support team and has no code to offer, only a large ticket export that he revisits with new questions every few days. Each time, he attaches the file to a fresh chat.

Claude Code Projects handles work that isn't code, including a ticket export or a folder of contracts. The feature is in public beta on Pro, Max, Ultra, Team, and Enterprise plans. A project is an ongoing conversation in which Claude starts a thread, a separate working session, for each task.

Gabriel uploads the documents instead of adding a repository. He then asks something like "find the ten most common integration mistakes in these tickets." Threads deliver each write-up as a file in the project's **Context** tab, and his next question goes into the same conversation.